A user may notice that work finished on a different model than the one it began with, and that no prompt appeared beforehand. Three situations can lead to this: the original model was overloaded, it failed, or the administrator's model list no longer includes it. In each case the substitute comes from the models the administrator configured. This unprompted model switching is built into Claude Desktop on third-party (3P) from version 20.10192.0 onward, and it lets the affected work continue.